1920x1080 px and 3840x2160 px images show how Claude's two resolution tiers diverge. The standard tier, used by models other than Claude 4.7 and later, reduces both sizes to 1456x819 px, so each costs 1,560 visual tokens (28×28-pixel patches). The high-resolution tier, used by Claude 4.7 and later models, treats them differently. It leaves the 1920x1080 px image untouched at 2,691 tokens and downsizes the 3840x2160 px image to 2576x1449 px, which costs 4,784 tokens.